An agent planned for a Claude Code plugin is underspecified until three things are decided: proactive or reactive triggering, the tools it requires, and the format of its output. A planned skill likewise needs its triggers, the knowledge it supplies and its level of detail fixed. If users invoke the skill themselves, its arguments, its tools and the choice between interactive and automated operation also need answers. These checklists for agents and skills belong to Phase 3 (Detailed Design & Clarifying Questions) of plugin-dev's `/plugin-dev:create-plugin` command.